The Anthropic account team, not the customer, makes the link for a company whose own customers use Claude through its product on Claude in Microsoft Foundry. What the team links is the company's Foundry organization. Such a company shouldn't enter its Azure subscription in the Verification Portal, the site where cloud accounts are otherwise linked to an Anthropic organization through self-service steps.